**I'm budgeting a coding agent that works for long stretches. Which Claude model is built for that, and at what rate?**

*Finance wants per-token numbers by Friday.*

Look at Claude Opus 5.6, the Claude model aimed at complex projects such as long-running agentic coding and knowledge work. In API requests, you identify it as `claude-opus-5-6`. For the spreadsheet, input costs $4 per million tokens and output costs $20 per million tokens. As a worked case, 10 million input tokens plus 2 million output tokens would total $80 at those rates. There is one check to make first: organizations that use zero data retention should review the data retention requirements before selecting Claude Opus 5.6.